**Claude LTI setup: the three stages**

Setup of the Claude LTI, the integration between Claude for Education and the Canvas Learning Management System, runs in three ordered stages:

1. Create a Claude LTI Developer Key in Canvas.
2. Install the Claude LTI as an app in Canvas.
3. Turn on the Canvas integration in Claude for Education organization settings.

The first two stages take place in the Canvas admin area. The third requires signing in to Claude for Education as an administrator.